# Anatomy of Anthropic's frontend aesthetics prompt

Anthropic's article "Improving frontend design through Skills," published November 12, 2025, presents a general-purpose prompt of about 400 tokens wrapped in `<frontend_aesthetics>` tags. It moves from context, through targeted advice and a list of things to avoid, to a final warning.

The opening names the problem before giving any instruction:

```
You tend to converge toward generic, "on distribution" outputs.
```

The authors say they have found that this kind of high-level context, which explains the problem and what is being solved for, is a helpful tactic for calibrating a model's outputs.

Targeted advice follows for four design dimensions: typography, color and theme, motion, and backgrounds. The typography advice asks Claude for fonts that are "beautiful, unique, and interesting" and steers it away from generic ones like Arial and Inter.

Next the prompt names four generic AI-generated aesthetics to avoid:

- Overused font families (Inter, Roboto, Arial, system fonts)
- Clichéd color schemes, particularly purple gradients on white backgrounds
- Predictable layouts and component patterns
- Cookie-cutter design that lacks context-specific character

The closing lines address a second failure. According to the authors, even with explicit instructions to avoid certain patterns the model can default to other common choices, such as Space Grotesk for typography. They describe this as converging on a different local maximum. To counter it, the prompt tells Claude to vary between light and dark themes, different fonts and different aesthetics, and it ends with "it is critical that you think outside the box!"